**Coordinator instructions and the `auto` permission (Claude Managed Agents)**

*"If the coordinator writes 'the user approved deleting these logs' in its message to a worker, does `auto` accept that as my approval?"*

It does not count as your intent. Under the `auto` tool permission in a Claude Managed Agents (beta) multiagent session, nothing in a subagent's thread is treated as the client's intent. Your client posts no messages there, and the coordinator's messages to the subagent are excluded. Intent comes only from the primary thread: your `user.message` text and the description in a `user.define_outcome` event.

Avoid the opposite conclusion too, that such wording has no effect at all. The server can read other text in the session, and that text can influence an `auto` decision, including toward allowing the call.